The settings screen of a subtitle-editing tool should fill its model dropdown by asking Claude's API which models exist, and a later milestone would let editors upload a style guide once and reuse it. The tool runs on Claude Models on Google Cloud (Google managed), where neither plan works as drawn.

Listing models would use the Models API, one of five API endpoints that this offering doesn't support. The other four are the Message Batches API, Admin API, Compliance API, and Usage and Cost API. The upload idea depends on the Files API, which is unsupported as an input source, as are URL sources for images and documents.

To decide what goes in the dropdown, search "Claude" in Model Garden or read Google Cloud's "Anthropic Claude models on Agent Platform" page. Available models differ by region.